# Worked Example: Citing Three Claims in an Earnings Update

The report template in the earnings-analysis skill, which belongs to the earnings-reviewer plugin in Anthropic's financial-services repository, gives sample citations for three kinds of claim. Each pairs a sentence that states exact figures with a numbered footnote whose document names become hyperlinks. The skill's style rule asks for numbers up front, preferring "Revenue grew 15% to $1.2B" to "Strong revenue growth", and the samples follow it.

**A beat or miss against consensus**

```
Revenue of $2.45B beat consensus of $2.39B by $60M (2.5%)¹

¹ Bloomberg consensus as of market close November 6, 2024; Company earnings release November 7, 2024
```

The footnote names the consensus provider with its as-of date and gives the date of the release. The words "earnings release" carry the link.

**A guidance change**

```
Management raised FY2024 revenue guidance to $9.8-10.0B from prior $9.5-9.7B²

² Q3 2024 Earnings Call, November 7, 2024, CFO prepared remarks
```

Here the call, its date and the speaker's remarks are identified. The footnote goes on to attribute the prior guidance to the Q2 earnings call of August 8, 2024, and both calls are linked.

**A key operating metric**

```
Enterprise customers grew 23% YoY to 845, with net revenue retention at 128%³

³ Q3 2024 10-Q, page 23
```

This footnote also cites slide 8 of the Q3 2024 Investor Presentation, with "10-Q" and "Investor Presentation" each hyperlinked.

In the finished Word file, every such link is blue, underlined and opens on Ctrl+Click. Readable labels stand in for raw addresses, since the template allows no plain-text URLs.